**Dispatcher log search for leftover volumes**

The `cma-dispatcher` log in self-hosted Claude Managed Agents on Kubernetes can list sessions that appear deleted yet still have a `/workspace` volume:

```bash
kubectl -n cma logs deployment/cma-dispatcher --since=6m \
  | grep "could not check the claim's session" | grep "403 Forbidden"
```

These lines are written every 5 minutes, and each shows the ID after `session_id`. If your session is missing, wait 5 minutes and retry. If it remains missing, run:

```bash
kubectl -n cma get sandboxes -l anthropic.com/session-id=<session-id>
```

Empty output means the volume is gone. Outside GKE, use `sandboxclaims` in place of `sandboxes`.